**Six tasks of the monday CRM plugin, compared**

The Claude marketplace listing for the monday CRM plugin names six tasks that a user can carry out in a monday CRM (customer relationship management) system through plain language. They can be sorted into two groups: tasks that create a structure or a view, and tasks that check, repair or refresh existing records. The grouping is a study aid, and the wording in quotation marks is the listing's own.

| Group | Task as listed | What it concerns |
|---|---|---|
| Create | "Build a pipeline from scratch" | A new pipeline |
| Create | "start the day with a ranked deal briefing" | Deals placed in ranked order |
| Create | "spin up a forecast dashboard" | A dashboard of forecasts |
| Maintain | "audit board health" | The condition of boards |
| Maintain | "clean up messy data in bulk" | Untidy data, handled in bulk |
| Maintain | "turn meeting notes into deal updates" | Notes converted into updates on deals |

The first group gives a user somewhere to track deals and two ways to look at them, one a briefing and the other a dashboard. The second group starts from material that is already there: boards, data or notes from a meeting.

Both groups share one property. According to the listing, each of the plugin's skills, its term for these capabilities, writes its result back into monday. That result takes the form of a real update, a doc or a dashboard.